**Warning badge on a variant: how?**

*Eval hill-climbing on a Claude app. Round 3 jumped implausibly. Want the doubt visible to anyone who reads the report later.*

Add a `suspicious` field to that round's `summary.json`, holding a single-line string that states the concern:

```json
{
  "suspicious": "Judge score jumped more than a wording tweak explains; may reward bullet formatting"
}
```

Put it alongside the file's existing contents. Because the note sits in the round's own summary, it stays with that variant instead of getting lost in chat. The full report viewer displays it as a warning badge. The note records the doubt but doesn't resolve it, so still spot-check some outputs by hand.